Kofi, a purchasing clerk, lets Claude fill a cart on an office supply site and then types the company card number himself. He asks his administrator what else can see the page while Claude is working.

In Claude's built-in browser and in Claude in Chrome, Auto runs automated safety checks before most actions. Those checks can see the latest screenshot, and Anthropic can keep a copy of that screenshot in its record of the check. Both browsers are designed to hide some sensitive information that users enter, such as passwords and credit card information. The protection has a limit: detection won't catch everything. The administrator's accurate answer to Kofi is that the card number is a kind of information both browsers are designed to hide, with no guarantee that it is hidden every time.